**Code walkthrough: `AudioCapture::OnMixedAudio` in the Zoom plugin**

The Raw Audio Capture example in the Zoom plugin (`partner-built/zoom-plugin` in Anthropic's knowledge-work-plugins repository) records mixed audio, the combined stream of all participants in a Zoom Video SDK session on Windows, with a C++ class named `AudioCapture`. Its constructor opens the output `std::ofstream` in binary mode with `m_outputFile.open(outputPath, std::ios::binary)`. Recording happens in this method:

```cpp
void AudioCapture::OnMixedAudio(AudioRawData* data) {
    if (!data) return;
    std::lock_guard<std::mutex> lock(m_mutex);

    char* buffer = data->GetBuffer();
    unsigned int length = data->GetBufferLen();
    unsigned int sampleRate = data->GetSampleRate();
    unsigned int channels = data->GetChannelNum();

    if (m_sampleCount == 0) {
        std::cout << "Audio format: " << sampleRate << " Hz, "
                  << channels << " channel(s)" << std::endl;
        m_sampleRate = sampleRate;
        m_channels = channels;
    }
    if (m_outputFile.is_open() && buffer && length > 0) {
        m_outputFile.write(buffer, length);
    }
    m_sampleCount++;
    if (m_sampleCount % 500 == 0) {
        std::cout << "Audio samples: " << m_sampleCount << std::endl;
    }
}
```

A null `data` pointer ends the call at once; otherwise a lock guard takes the mutex. Four getters on the SDK's `AudioRawData` object then supply the PCM buffer as a `char*`, its length, the sample rate and the channel count.

On the first callback, while the counter is still zero, the method logs the rate and channel count and stores them. Bytes reach the file only if three conditions hold together: the file is open, the buffer is non-null and the length exceeds 0. The counter rises by one per callback, despite its name `m_sampleCount`, and a progress line appears every 500 callbacks. When the object is destroyed, its destructor locks the mutex, closes the file, and prints the count, sample rate and channels.